Priyanka, an Owner at a software company, opens her organization's Claude settings and finds several brand styles shared with the whole company, one of them marked as the default. She doesn't remember sharing any of them.

These are design systems that moved from standalone Claude Design, the app at claude.ai/design, into Claude Artifacts. On Team and Enterprise plans, moved design systems can arrive already shared: published design systems that weren't private in standalone Claude Design are shared with everyone in the organization. If the organization's default design system moves, it becomes the default in Artifacts too, unless a default has already been set there.

She can review them in Organization settings > Artifacts, under Design systems, and as an Owner she can set or remove the default.